**Decision guide: is Claude over capacity, or is there an incident?**

Two system-wide conditions can stop Claude from answering, and each calls for a different response.

**A capacity constraint** arises when Claude's infrastructure is under high demand system-wide. In a chat, you may see: "Due to unexpected capacity constraints, Claude is unable to respond to your message. Please try again soon."

**A service incident** is a disruption in which Claude is unavailable, or significantly degraded, for all or most users. It reflects an actual technical problem in Anthropic's systems.

| Question | Capacity constraint | Service incident |
|---|---|---|
| Is there a technical problem? | No. The system is working normally while it manages high demand across all users. | Yes. It is an actual technical problem. |
| Does it appear at status.claude.com? | No, because it is normal load management. | Yes, confirmed incidents are listed there. |
| What should you do? | Try again in a few minutes. | Follow the updates on the status page. |

**If you see the capacity message,** do not treat it as an outage. The condition is temporary and typically resolves as demand patterns shift through the day. Finding nothing on the status page is expected in this situation, since capacity issues are not posted there.

**If you suspect that Claude is down or badly degraded,** visit status.claude.com to check for a confirmed incident. For any active incident, the page gives real-time updates on its scope, its impact, and the progress toward resolving it.